**Can I test my new Claude skill in the same conversation where I've been working on it?**

Open a new chat for the test. A skill is a set of written instructions that Claude opens when a job matches it, and the point of a fresh chat is that Claude then has nothing but the skill to go on. Check memory too: if it is turned on, switch it off for that one chat, and do so before you send your first message. The Help Center explains how to do this. Once the chat is set up, run the skill on a made-up example or on material of your own.